**I put `Data access allowed: files only` in my run settings for clinical-trial-forecast. That hard-blocks the agents from going online, doesn't it?**

No. In the clinical-trial-forecast skill from Anthropic's anthropics/life-sciences repository, "files only" is an instruction to the agents, and nothing enforces it. The same holds for the rule that keeps your question and background away from the steps that search the web. The README names two steps to take if you want to be sure. Turn off research connectors in Claude Science under Settings > Connectors. And if your background information is sensitive, leave the optional BACKGROUND field of the request as none:

```
BACKGROUND (confidential, supplied by the person; optional)
none
```